Before writing integration tests for a brewery's Claude Enterprise plugin tooling, a QA engineer wants a list of the calls to simulate as refused when the company's own encryption key goes offline.

In an organization with a customer-managed encryption key, the Plugins API refuses four kinds of request with `400` while the key is unavailable:

```
GET  /v1/organizations/plugins/{plugin_id}/versions/{version}/content   archive download
POST /v1/organizations/plugins                                          create a plugin
POST /v1/organizations/plugins/{plugin_id}/versions                     create a version
POST /v1/organizations/plugins/{plugin_id}                              change the served version
```

The served version is the version that members receive. The `error_code` on these refusals is `cmek_key_disabled` or `cmek_key_network_blocked`, so her tests need both codes for each call. She should also add two further cases: these requests can return `503` instead, and deleting a plugin in the library marketplace can return `400 cmek_key_disabled`. All of these failures clear when the key is restored.